**Q: Before I add the Kemory Plugin, I'd like to know when it kicks in. Am I right that it hooks into tool calls and prompts, and not only the start and end of a session?**

That's correct. The Kemory Plugin, listed on the Claude marketplace for persistent cross-session memory, uses six hooks, each of which runs at a particular event:

- `SessionStart` runs when a session starts.
- `UserPromptSubmit` runs when a prompt is submitted.
- `PreToolUse` runs before a tool call.
- `PostToolUse` runs after a tool call.
- `Stop` runs when Claude finishes responding.
- `SessionEnd` runs when a session ends.

Only two of the six are tied to session boundaries; the others concern tool calls, prompts and finished responses.